**We add MCP servers to our agents often, and our environment restricts outbound hosts. Must every new server's host go on the allowlist by hand?**

Only if you leave the host check on. In Claude Managed Agents (beta), when an environment uses `limited` networking, creating a session compares the host of each Model Context Protocol (MCP) server the agent declares with the environment's `allowed_hosts`. A host missing from that list makes session creation fail with a 400 error. You have two ways out: add the host to `allowed_hosts`, or set `allow_mcp_servers` to `true` in the environment's networking, which switches the check off. That second field is `allowMcpServers` in Java, `allowMCPServers` in PHP, `AllowMcpServers` in C# and `AllowMCPServers` in Go.